**Pre-launch check: does my Go handler miss any failure path?**

*We ship next week. Our Go code for the Claude API switches on status codes and that's all. What would a handler with full coverage look like?*

It needs two layers: API errors, which arrive as `*anthropic.Error`, and transport errors, which don't.

```go
_, err := client.Messages.New(ctx, params)
if err != nil {
    var apierr *anthropic.Error
    if errors.As(err, &apierr) {
        switch apierr.StatusCode {
        case 404:
            // bad model ID / resource
        case 429:
            // back off and retry
        default:
            // other API error
        }
    } else {
        // transport-level error
    }
}
```

The `default` arm picks up every other non-2xx status, where `apierr.StatusCode` and `apierr.RequestID` are available. The `else` arm is the one a status-only switch leaves out, and it handles network failures such as a `*url.Error` wrapping a `*net.OpError`.